**`--google-cloud-base-url` and its environment variable twin**

`--google-cloud-base-url` is the `ant` CLI flag that sets the base URL for Claude Models on Google Cloud (Anthropic managed), and `ANTHROPIC_GOOGLE_CLOUD_BASE_URL` is the matching environment variable. With neither supplied, the URL is derived from the project, location and workspace ID. The latest version of the beta SDK client also chooses, request by request, between the workspace base URL and the workspace-free `claudeOrganization` base URL, but only while no base URL has been set by hand.